SSH, Git LFS and redirects are all unavailable when a self-hosted Claude Managed Agents server talks to a Git host. The first two are unsupported, and redirects are refused, so a URL that relies on the redirect for a renamed repository fails. The host itself qualifies only if it takes the token as the password of HTTP Basic authentication, paired with the username `x-access-token`.